**Security review flagged `spiffe://prod.example.com/ns/inference/*` in our Anthropic federation rule. Are they being too strict?**

That depends on one question: should every workload registered under `ns/inference/` map to the same Anthropic service account? If yes, the wildcard is appropriate. If any of them shouldn't, the reviewers are right.

In an Anthropic federation rule for SPIFFE, `subject_prefix` is matched against the workload's SPIFFE ID, the `sub` claim of its JWT-SVID token. A trailing `*` accepts every ID that begins with the prefix. Keep the value as specific as the workload allows. For a single worker, that means its full ID:

```json
"subject_prefix": "spiffe://prod.example.com/ns/inference/sa/worker"
```